**Our reporting job calls `/v1/organizations/cost_report` on a Console org. We're adding Claude Platform on AWS and the Anthropic-managed Google Cloud offering. Same job, new credentials, right?**

No, that endpoint doesn't exist on either of the new platforms. The two legacy Admin API reports are offered unevenly:

| Platform | `usage_report/messages` | `cost_report` |
| --- | --- | --- |
| Claude Console organization | yes | yes |
| Claude Models on Google Cloud (Anthropic managed) | yes | no |
| Claude Platform on AWS | no | no |

All three platforms serve the beta Usage and Cost Analytics endpoints, `GET /v1/organizations/analytics/usage` and `GET /v1/organizations/analytics/cost`, so build the shared job on those. Their history starts at 2026-01-01 and goes back at most 456 days, and each platform authorizes the calls in its own way.